A data engineer whose company runs everything on Google Cloud wants to try a Claude agent that operates a desktop, working within his existing cloud project.

The Anthropic Computer Use Demo in anthropics/claude-quickstarts supports Vertex. Its Vertex example builds the image locally, logs in with `gcloud`, and then starts the container:

```bash
docker build . -t computer-use-demo
gcloud auth application-default login
export VERTEX_REGION=%your_vertex_region%
export VERTEX_PROJECT_ID=%your_vertex_project_id%
docker run \
    -e API_PROVIDER=vertex \
    -e CLOUD_ML_REGION=$VERTEX_REGION \
    -e ANTHROPIC_VERTEX_PROJECT_ID=$VERTEX_PROJECT_ID \
    -v $HOME/.config/gcloud/application_default_credentials.json:/home/computeruse/.config/gcloud/application_default_credentials.json \
    -p 5900:5900 \
    -p 8501:8501 \
    -p 6080:6080 \
    -p 8080:8080 \
    -it computer-use-demo
```

Inside the container, his region arrives as `CLOUD_ML_REGION` and his project ID as `ANTHROPIC_VERTEX_PROJECT_ID`. The mount places his credentials file at the same path under `/home/computeruse`. Those Google Cloud credentials need appropriate permissions to use Claude on Vertex.